In an orchard's harvest-planning project, a teammate's notes describe "a little agent on our server that talks to Anthropic". The developer reading them assumes an AI agent has been installed next to the private picking-schedule MCP (Model Context Protocol) server and goes looking for its prompt.

The notes mean cloudflared, one of two containers in the stack for MCP tunnels on Claude Platform (research preview, access by request). It is Cloudflare's open-source tunnel connector, also called the outbound connector, and it is not related to a Managed Agent.

Its work is transport. cloudflared initiates the outbound-only connections from the orchard's network to the tunnel edge, Cloudflare's edge servers, on port 7844. It then carries encrypted traffic between that edge and the proxy, Anthropic's routing container. It sees only ciphertext; routing requests to the picking-schedule server is the proxy's task.